**Briefing for owners: weak resumes and the "cannot assess" band**

The hiring-screener skill in Anthropic's small-business plugin is built on the claim that the strongest field hire in a trade often has the worst resume in the stack. Points awarded for presentation, it argues, are points withheld from the question of whether the person can do the job, so scoring only on the job post's requirements yields a better shortlist.

Two instructions to Claude follow. It should score the work behind the wording, since a plain description and a polished one may refer to the same job. Where a resume says nothing about a criterion, it should enter a dash and avoid inferring, because guesses admit bias in both directions.

Dashes on must-have or heavily weighted criteria place a candidate in a band called "cannot assess," which is separate from the rejection pile. A short email usually settles the question, as in the skill's example:

```
Hi Marcus — quick question before we go further. Does your EPA 608
certification cover Universal? Wasn't clear from your application.
Thanks, Ray
```

The guidance states that "People who are bad at resumes are not bad at the job," and describes this band as the place where a small business out-hires a company with an applicant tracking system.

Hiring remains the owner's job. The skill supplies an ordered, evidenced list, while the owner adds a trusted reference, a sense of how the role fits the crew, and interview impressions. The intended benefit is that the owner's judgment goes to five well-evidenced candidates instead of sorting forty PDFs at 10pm.